**The speedometer example in the Claude Cookbook vision notebook**

The speedometer example in "Best practices for using vision with Claude" (Claude Cookbook, May 8, 2024; model `claude-opus-5-5` in its code) shows a mistake about units. Given a picture of a speedometer and the question "What speed am I going?" with no examples, Claude answered 140 kilometers/hour, or about 87 miles/hour. The correct reading was 140 miles/hour. The notebook addresses the error by adding sample images with correct answers to the prompt, after which Claude answered 140 miles per hour.